**Measuring a Claude prompt before sending it from a cloud platform**

A developer who reaches Claude through Google Cloud or Microsoft Foundry may want to know the size of a prompt in input tokens before generating anything. That measurement is available on Microsoft Foundry, on the Google managed route of Google Cloud, and on the Anthropic managed route of Google Cloud. The request URL differs on each one, and Foundry authenticates differently from the Google Cloud routes, so a request written for one platform has to be adapted for another. The feature that answers the question is the Token Count API, listed as Count tokens in a Message, which counts without creating a Message.